**The review-reputation skill only looks at public star reviews like Google and Yelp, right?**

No. The example report for that skill, in the small-business plugin of Anthropic's knowledge-work-plugins repository, also draws on PayPal disputes, HubSpot tickets and Gmail threads. For the sample business Okonkwo Mechanical it gives a count for each input:

```
Google reviews (export)      14 in window
Yelp (web, partial)           6   — page shows most recent only
PayPal disputes               2
HubSpot tickets               9
Gmail threads                11
Shopify orders                —   not connected
```

Google reviews came from an export the owner downloaded, and Yelp was read from the web. Shopify orders still get a line even though Shopify was not connected in the example, marked "not connected" with a dash where the count would be.